**How to read rate limit headers and the request id with the Claude C# SDK**

An ordinary call to `client.Messages.Create` gives back the parsed message. To see the HTTP response headers as well, follow these steps.

1. Insert `WithRawResponse` directly after the client, so the call reads `client.WithRawResponse.Messages.Create(...)`. The result is the HTTP response, held here in a `using var` declaration.
2. Look up a header by name with `TryGetHeaderValues`. Use it as an `if` condition, and take the values from its `out` variable. The Claude API's rate limit headers all follow the naming pattern `anthropic-ratelimit-*`, and `anthropic-ratelimit-requests-remaining` is one of them.
3. Read the request id from the `RequestID` property of the raw response. No header lookup is needed for it.
4. Await `Deserialize()` to obtain the usual `Message` object.

```csharp
using System;
using Anthropic;
using Anthropic.Models.Messages;

AnthropicClient client = new();

using var response = await client.WithRawResponse.Messages.Create(new MessageCreateParams
{
    Model = "claude-opus-5-6",
    MaxTokens = 1024,
    Messages = [new UserMessageParam { Content = "Hello" }],
});

if (response.TryGetHeaderValues("anthropic-ratelimit-requests-remaining", out var values))
{
    Console.WriteLine(string.Join(", ", values));
}
Console.WriteLine(response.RequestID);

Message message = await response.Deserialize();
Console.WriteLine(message.ID);
```

The program prints two identifiers from two different objects. `response.RequestID` comes from the raw HTTP response, and `message.ID` comes from the deserialized message. The header values are joined with `string.Join` so that they print on a single line.